A logistics company has 140 employees using Claude under one shared subscription, and the head of operations expects to hire 30 more people this year. He needs to know whether the current setup can absorb 170 users.

It can't. The Claude Team plan supports up to 150 seats, where a seat is one member's place on the plan. The first ten new hires fit, but an organization on Team that needs more than 150 seats has to look beyond it, and the route is to upgrade, migrating the organization from Team to the Enterprise plan.

The Team plan also has a floor. It requires a minimum of two members, so a solo consultant can't buy it for one person alone. Its range runs from 2 to 150 seats.